# Worked example: reading a Claude Enterprise rollout from the activity feed

An admin reviews the first week of a Claude Enterprise rollout using the Compliance API endpoint `GET /v1/compliance/activities`. Here is how each day's events read.

**Monday.** The admin hands a setup checklist step to Priya, whose email address has not joined the organization yet. That is allowed, since a step can go to a member or to such an address, and it appears as `admin_setup_checklist_step_delegated`. Reassigning the step to Tom produces the same type again and replaces the earlier delegation. Withdrawing a delegation would produce `admin_setup_checklist_step_delegation_cancelled`.

**Tuesday.** A billing detail is set, producing `billing_detail_updated`. The activity does not include the value. The same type also covers a removed value and the acceptance or refusal of a change Anthropic proposed. An edit to the billing email recipients shows as `billing_emails_updated`.

**Wednesday.** Tom's personal Claude account begins moving into the organization with its data, including conversations, projects and files: `account_migration_started`. `account_migration_completed` follows, meaning the data is now part of the organization. A migration that did not complete would be `account_migration_failed`. User-initiated self-service account deletion is a different type, `account_deleted`.

**Thursday.** Tom asks for a role upgrade, logged as `admin_request_created`, a type that also covers seat upgrades, limit increases, joining the org and end-user invites. The admin dismisses it. `admin_request_resolved` is recorded for approvals and dismissals alike, even when nothing else about the member changed.

**Friday.** The admin approves pending member requests to enable an MCP connector. This decision has its own type, `admin_connector_request_resolved`, which also covers dismissals.